"Do we have to tag a dummy project just to get numbers?" asks a developer at a robotics startup. The firmware team lives in Claude Code sessions, none of the company's claude.ai projects carries a tag, and he wants Claude cost per robot model.

No dummy project is required. A Usage and Cost Analytics API report with chat and session tags counts labeled work outside projects, and tagged projects are optional for it. The organization does have to complete the prerequisites for a report by project tag: access, a tag key and an Analytics API key.

Members also need a tag that they can add to chats and sessions. An owner enables that on the tags page in claude.ai by setting the tag's **Chats and sessions** setting to **Optional** or **Required**. These reports are in beta for eligible Claude Enterprise organizations.